A platform engineer inherits several Claude Managed Agents deployments from a colleague who has left, and she wants to know what each new session is told the moment it starts. The Anthropic Terraform provider (`anthropics/anthropic`, in public beta) exposes this through the `anthropic_beta_deployments` data source. Every deployment in its `items` list has a read-only `initial_events` list, which holds the events sent to each session immediately after creation.

```hcl
data "anthropic_beta_deployments" "all" {}

output "first_events" {
  value = data.anthropic_beta_deployments.all.items[0].initial_events
}
```

Each entry in `items.initial_events` has three nested read-only attributes: `system_message`, `user_define_outcome` and `user_message`. The first holds system content blocks to append, the second holds a task specification with a grading rubric, and the third holds the content blocks of a user message.